**Our support workflows have lots of steps and company-specific rules. Has anyone building on Claude spoken to that kind of complexity?**

Ashwin Sreenivas, a CTO and co-founder, addresses it in a quote on Anthropic's customer support solutions page. He calls Claude "uniquely skilled at understanding and following intricate, multi-step processes with high accuracy." On company-specific rules, he says Claude can navigate the nuanced business logic of each company's support processes, and that it does so "while catching potential errors before they happen." These are Sreenivas's claims as a customer. He names no Claude model version and puts no number on the accuracy he describes.